**Billing tickets and technical tickets need very different instructions, yet they share one Claude API prompt. Would separate classifiers per branch buy us anything?**

Yes: greater nuance and accuracy, which is the main benefit of a classifier hierarchy. In that design, intents are arranged in a tree, and every parent path can have a prompt of its own. The prompt under Billing Questions can concentrate on telling Invoice Clarification from Payment Processing, while the one under Technical Issues deals with Software Installation versus Hardware Troubleshooting. Classification becomes more targeted and context-specific, which can improve accuracy and allow more nuanced handling of customer requests.

The price is time. Running multiple classifiers on a ticket can add latency, so Anthropic recommends building the hierarchy on Haiku, the fastest model.